# What a Claude Code mod can reach, and how

A mod is code that extends Claude Code through hooks, the functions that run when events fire. Each hook receives the mods API as its first argument, `$`, and that object is the mod's only route to files, processes, and the network. Calls made through it carry the same permissions as the user running Claude Code.

The hooks module has no access of its own. It has no Node.js APIs, no timer globals such as `setTimeout`, and no direct file or network access. Standard JavaScript and web APIs are still there, including `URL`, `TextEncoder`, `AbortController`, and `crypto.subtle`.

The methods on `$` are grouped into namespaces, each covering one kind of access.

**Files.** `$.fs` offers `read(path)`, `write(path, text)`, `exists(path)`, `stat(path)`, and `list(path)`. A relative path resolves against the session's working directory. When the hook is handling a subagent's event, it resolves against that subagent's working directory instead, and `$.process` follows the same rule.

**The network.** `$.http.fetch(url, init)` sends a request over `http` or `https`. After the body is read, it resolves to `{ status, ok, headers, text }`.

**Saved data.** `$.store` is a JSON key-value store that belongs to the mod's plugin. It is kept between local sessions on the same machine.

**The conversation.** `$.session.messages()` returns the transcript as a list of `{ role, text, toolUses }`, and `$.session.usage()` reports context window use and plan limits. The working directory, the model, and more also come from `$.session`.

**Compiled code.** From Claude Code v2.1.326, `$.wasm.compile('./engine.wasm')` turns a file of up to 64 MiB into a module for `WebAssembly.instantiate`. Its path has to be a string literal, and it is relative to the calling file.